**Agent-written scripts in async-tool sessions**

Agent-written scripts are how tool calls get made in a Claude Managed Agents (beta) session that has async tools: the agent writes a script and calls its tools from it. These scripts are within reach of `user.interrupt`, the event that stops a running agent. On every thread that the interrupt reaches, it ends the scripts that haven't finished and closes the calls belonging to them.